**What it takes for Claude Tag to reach a host**

One approval is enough for an outbound request from Claude's sandbox in a Slack channel session, provided no blocked domain stands in the way. It can come from a credential's allowed websites, from an allowed domain entry, or from the network access setting of the environment. With none of them, the host is unreachable. GitHub API calls and git operations are the exception; in an Anthropic-hosted environment they use a separate GitHub proxy. These three sources of approval are the allow layers of Claude Tag's Agent Proxy.